**Giving tools, rules, reference text and chat their own cache segments in Claude (Python SDK)**

A travel agent bot has tool definitions, fixed rules, a knowledge base of destination guides and a running conversation. To cache each as its own segment, the Messages API request closes every part with a marker: on the last tool, the rules block, the guides block and the final user text. That uses all four prompt cache breakpoints, each written as `cache_control`.

```python
client = anthropic.Anthropic()

response = client.messages.create(
    model="claude-opus-5-6",
    max_tokens=1024,
    tools=[
        {
            "name": "search_guides",
            "description": "Search destination guides",
            "input_schema": {
                "type": "object",
                "properties": {"query": {"type": "string"}},
                "required": ["query"],
            },
            "cache_control": {"type": "ephemeral"},
        }
    ],
    system=[
        {"type": "text", "text": "Booking rules...", "cache_control": {"type": "ephemeral"}},
        {"type": "text", "text": "Destination guides...", "cache_control": {"type": "ephemeral"}},
    ],
    messages=[
        {
            "role": "user",
            "content": [
                {
                    "type": "text",
                    "text": "What can I see in Lisbon?",
                    "cache_control": {"type": "ephemeral"},
                }
            ],
        }
    ],
)
```